**Study exercise: match the request to the Anthropic API**

Four Anthropic APIs report on an organization, each for a different need:

| Need | API |
| --- | --- |
| Claude Code sessions, code changes, tool usage | Claude Code Analytics API |
| Token usage and costs | Usage and Cost Analytics API |
| Engagement, adoption, cost data | Claude Enterprise Analytics API |
| Audit and compliance data (own key types) | Compliance API |

Name the API for each request below, then check the answer.

**Request 1.** A team lead in a Claude Platform organization asks how many Claude Code sessions each developer ran on a given day and how many commits resulted.
*Answer:* The Claude Code Analytics API, called with a Console Admin API key. Its daily metrics for each user include sessions, lines of code, commits, pull requests and tool acceptance.

**Request 2.** A finance analyst wants to follow the organization's token consumption and the resulting bill.
*Answer:* The Usage and Cost Analytics API. The answer is the same for a Claude Console organization and for a Claude Enterprise organization, since the API serves both.

**Request 3.** The same team lead asks whether developers accept what Claude Code's tools propose.
*Answer:* The Claude Code Analytics API again, because tool acceptance is among its metrics.

**Request 4.** A Claude Enterprise administrator asks which skills and connectors people use.
*Answer:* The Claude Enterprise Analytics API, which takes an Analytics API key created in claude.ai. The Console Admin API key from Request 1 cannot call it.